A developer running the Claude Code CLI against Microsoft Foundry can clear one token failure in either of two ways. Setting up Microsoft Entra ID on the environment lets Claude Code obtain tokens from the Azure SDK default credential chain with no key to store. Alternatively, placing a key from the Microsoft Foundry portal in the `ANTHROPIC_FOUNDRY_API_KEY` environment variable authenticates with an API key. Either step is the remedy for the message that reads "Failed to get token from azureADTokenProvider: ChainedTokenCredential authentication failed".